Claude Desktop on third-party (3P), the mode that uses an inference provider the organization configures, bundles the web application inside the desktop app. It takes its settings from OS-native configuration (managed by MDM, meaning mobile device management, or set per user), a bootstrap server, or the claude.ai admin console. Standard Claude Desktop is built differently: it loads the web application from claude.ai, sends inference to the Anthropic API, and is configured in the admin console at claude.ai.